**The `adaptive thinking is not supported on this model` error**

This message accompanies a 400 `invalid_request_error` from the Claude API. It means the request contained `thinking: {"type": "adaptive"}` but targeted a model that supports only extended thinking, namely Claude 4.5 or an earlier model. Extended thinking uses the `enabled` type together with `budget_tokens`, so the corrected field has this shape, with a number in place of `N`:

```text
thinking: {"type": "enabled", "budget_tokens": N}
```